For controlling how long Claude's answers run, the technique to use is prompt engineering, which means writing the prompt so that it steers the model's output. Current models such as Claude Sonnet 5.6 and Claude Haiku 5.5 give engaging responses suited to rich, human-like interactions. A developer on the Claude API who prefers something shorter guides the model toward the desired length through the prompt, for example by telling it to answer in two sentences.